**I remember the interface type enum in the Zoom Contact Center Android SDK starting with "ZoomCCInterface", same as the class. Correct? And what are the other enums?**

Not according to the Android reference map in the Zoom plugin for Claude, found under `partner-built` in anthropics/knowledge-work-plugins. That map, an index of the SDK's names, spells the enum `ZoomCCIInterfaceType`, with a double I after `ZoomCC`. The core type `ZoomCCInterface` has a single I in that spot, which makes the two easy to confuse.

The map lists five enums for the Zoom Contact Center Android SDK:

- `ZoomCCIInterfaceType`
- `ClientEvent`
- `IMStatus`
- `CCServerType`
- `VideoPreviewOption`

Of these five, only `ZoomCCIInterfaceType` carries the `ZoomCC` prefix.